**Validation of Slack's own IDs in the Claude Tag API**

Slack's own ID is checked when it appears in a query parameter or under `slack` in a request body of the Claude Tag API (beta, Claude Enterprise organizations only). The API returns `400` if any of these is true:

* The first letter is wrong, which is the case for a `slch_` or `slws_` ID issued by the Claude Tag API.
* Something other than capital letters and digits follows the first letter.
* The ID runs past 32 characters.